**`mcp__reports__v2__*` in a Claude Code subagent's `tools` field**

The entry `mcp__reports__v2__*` grants a Claude Code subagent every tool from an MCP server named `reports__v2`. It is built from three parts: the prefix `mcp__`, the server's whole name including its internal double underscore, and the suffix `__*`. The suffix is required for a name like this. The shorter form `mcp__reports__v2` matches none of that server's tools.

```yaml
---
name: report-reader
description: Reads data from the reports__v2 server
tools: mcp__reports__v2__*
---
```